**Installing the skill-creator plugin**

skill-creator is a Claude Code plugin that automates comparing runs with and without a skill. To install it in a terminal, start Claude Code by running `claude`, then enter this at the Claude Code prompt:

```text
/plugin install skill-creator@claude-plugins-official
```

In the VS Code extension or the desktop app, install skill-creator from the official marketplace instead.